Claude Code supports the full technology stack at Classmethod, a Japanese cloud integrator, and that stack includes Ruby on Rails, Next.js and Terraform. In Anthropic's customer story, Classmethod described the tool's role with the words "Claude Code handles GitHub ISSUES-based implementation and test descriptions," meaning it carries out implementation work based on GitHub Issues and handles test descriptions.